**Defining an MCP server directly in a Claude Code plugin manifest**

A plugin author who wants to define an MCP server in the manifest itself, with no separate JSON file, supplies a server name and places `command`, `args` and `env` entries beneath it. The plugin-dev manifest reference illustrates this with a `github` server that pairs `node` with the script `github-mcp.js` and passes `GITHUB_TOKEN` in its environment. This is the inline form of the `mcpServers` field in `plugin.json`:

```json
"mcpServers": {"github": {"command": "node", "args": ["${CLAUDE_PLUGIN_ROOT}/servers/github-mcp.js"], "env": {"GITHUB_TOKEN": "${GITHUB_TOKEN}"}}}
```